The size of an agent's tool schemas decides whether deferring them saves money on the Claude API. At tens of thousands of tokens, deferral is worthwhile. At a few hundred tokens there is nothing meaningful to defer, and the extra search step costs tokens of its own. A Claude Cookbook claims agent (Sonnet, medium effort, cached; published August 9, 2026) fell in the small case, and its two deferral trials cost $0.0543 and $0.0537 per task against a baseline near $0.050, passing 8 and 9 of 10 claims. The feature tested was tool search, with tools flagged `defer_loading`.